An airline caterer ends its menu filenames with a revision tag, as in `…-rev3.xlsx`, and wants old revisions kept out of Claude. The filter catches short names but misses some very long ones.

The cause lies in how Inference hooks reports names. With file checks (beta, for Claude Enterprise organizations that have **Check files** on), Anthropic sends the caterer's AI security server a file frame before a covered upload is stored or reaches Claude. Its `file.file_name` string is the name the caller gave, or one that the upload route set in its place. A long name can be cut, usually with the extension kept, so the characters just before the extension are the ones a rule can't rely on.

A trailing revision tag sits exactly there. The developer should drop that match, and remember that the extension is only usually preserved and the name may not be the caller's.